Nadia does support triage and hands Claude Code tasks that are little more than a pasted ticket link. In her task list, some rows have odd titles that read like an answer to the task, or a refusal of it, rather than a label.

Those rows are in agent view, Claude Code's research-preview screen for background sessions, opened with `claude agents`, where each row shows a session's name. The odd titles came from the session-naming reply, which sometimes answered or refused the prompt instead of labeling it, as can happen with a prompt that is mostly a link. Claude Code v2.1.211 began discarding such a reply, and the row kept a name taken from the prompt text. On v2.1.211 or later, Nadia's link-heavy tasks keep prompt-based names whenever the naming reply goes wrong in this way.